**Q: We're moving from a managed identity provider to a Kubernetes cluster that we run ourselves. Key rotation never caused trouble with the Claude API before, so can I keep ignoring it?**

No, it now needs a check. Managed identity providers typically publish a new signing key ahead of first use on their own. Once you operate the issuer for Workload Identity Federation, confirm that your rotation policy does the same. This applies to a self-managed Kubernetes cluster, a SPIRE OIDC discovery provider, and an Okta custom authorization server with a configured rotation schedule.

The target is a new key in the JWKS (your public key set) at least 15 minutes before signing begins. Otherwise, `discovery` and `explicit_url` exchanges might fail for up to 1 minute. An `inline` issuer needs its keys updated by you.